**Isn't "make it clean and minimal" the standard way to get a fresh design out of a model? That's what I've always typed.**

On Claude Sonnet 5, that phrase tends not to produce variety. Generic instructions like it, or like "don't use that color," usually move the model from its default visual style to a different fixed palette.

Two approaches work reliably. The first is to specify a concrete alternative: name the palette, the type, the layout, and the button behavior, and Claude Sonnet 5 follows the spec precisely. The second is to have the model propose options before building, then implement only the one that gets picked. That breaks the default and puts the choice in the user's hands.